Tide tables reach a sailing school's Go backend through a decompressing reader, which the developer hands straight to `client.Files.Upload()`. A capture of the outgoing request shows a blank file name and a generic binary content type.

In the Anthropic Go SDK, upload parameters for multipart requests have the type `io.Reader`, and the SDK inspects the reader to label the form part. It takes the file name from a `Filename()` or `Name()` method and leaves it empty when neither exists. It takes the content type from a `ContentType()` method and otherwise sends `application/octet-stream`.

The decompressing reader has none of those methods, which explains both defaults. Wrapping it supplies the two values:

```go
File: anthropic.File(reader, "tides.json", "application/json"),
```